**Citation discipline in the brief-section-drafter skill**

The brief-section-drafter skill, part of the litigation-legal plugin in Anthropic's claude-for-legal GitHub repository, instructs Claude to produce a first draft of a brief section in which every assertion can be checked. Facts take a record cite: a Bates number (the identifier on a produced document), a deposition page:line reference, or an exhibit. Legal propositions take a case cite with a pincite, which points to the specific place in the opinion.

Gaps in that support are shown inline with three markers, which the skill says to use liberally:

- `[VERIFY: specific factual assertion]` flags anything not confirmed against the record.
- `[UNCERTAIN: specific legal proposition]` flags anything not confirmed against current authority.
- `[CITE NEEDED: specific cite — fact/rule believed but cite not yet pinned]` flags a point believed true that still lacks its cite.

The markers make the verification step explicit, and a draft that still carries unresolved ones is not final.

A second layer of labels records where each citation came from. Citations retrieved through a legal research connector are tagged `[Westlaw]`, `[CourtListener]`, `[Trellis]`, `[Descrybe]`, or the MCP tool name. Those found by web search are tagged `[web search — verify]`, those recalled from training data `[model knowledge — verify]`, and those supplied by the partner or senior associate `[user provided]`.

According to the skill, a citation tagged `verify` carries a higher fabrication risk than one retrieved by a tool, so it should be checked first. Claude is told never to strip or collapse these tags, since they are the reviewing attorney's fastest signal about which citations to Shepardize (check for continued good-law status) first before the brief is filed.